**Compliance configurations and plugin content scans**

Zero data retention, customer-managed encryption keys and similar compliance configurations can prevent a plugin version's content scan. For as long as the configuration applies, a fresh scan is impossible. The way forward is a newly stored version, which goes unscanned and shows `content_scan: null`. Once the configuration has been removed, obtain a new scan. The Plugins API signals this situation with a `content_scan` object whose `status` is `errored` and whose `reason` is `null`.